Preventing misuse and managing capacity are the two purposes behind usage restrictions on the Claude API. The API serves those purposes with two separate controls, one counted per minute and one counted per month. The per-minute control on requests and tokens is called a rate limit, and the monthly ceiling on API cost is called a spend limit. Both are enforced.